Technicians who restock vending machines type a fault code, and the app looks up the matching repair note instantly. It then makes one call so Claude can ask for the note and a second call to deliver it.

With the note already in hand, the first call is unnecessary. The Messages API accepts `search_result` blocks, which are pieces of your content labeled with a source and title, directly in a user message. One request to a supported model such as `claude-haiku-5-5` then returns a cited answer. The message's `content` looks like this:

```json
[
  {"type": "search_result", "source": "kb://fault-e12", "title": "Fault E12",
   "content": [{"type": "text", "text": "E12 means the coin chute is jammed."}],
   "citations": {"enabled": true}},
  {"type": "text", "text": "What does E12 mean?"}
]
```

This shortcut is unavailable in Managed Agents, where `search_result` blocks are accepted only inside tool results and `agent.message` events don't include citations.